**Q: An assistant message from the TypeScript Agent SDK came back with a cloud credential error. What is it complaining about?**

`'cloud_credential_error'`, one of the `SDKAssistantMessageError` values that the `error` field of `SDKAssistantMessage` can hold, means Claude Code couldn't obtain usable AWS, Google Cloud or Azure credentials on the machine it runs on. Look at the credentials available on that machine.

The value depends on your version. It requires TypeScript Agent SDK v0.3.267 or later, which bundles Claude Code v2.1.267. Azure has a higher minimum: for Azure, the value requires Claude Code v2.1.317 or later.

```typescript
function check(msg: SDKAssistantMessage) {
  if (msg.error === "cloud_credential_error") {
    console.error("No usable cloud credentials on this machine");
  }
}
```